**Comparing the Three Launch Models of the Message Batches API**

When Anthropic's Message Batches API entered public beta on the Anthropic API on October 8, 2024, it supported Claude 3.5 Sonnet, Claude 3 Opus and Claude 3 Haiku. The API processes groups of queries asynchronously, and Anthropic offers it at a 50% discount relative to standard API calls, for both input and output tokens. The table gives the batch prices from the launch announcement. MTok stands for one million tokens.

| Model | Anthropic's description in October 2024 | Context window | Batch input | Batch output |
|---|---|---|---|---|
| Claude 3.5 Sonnet | "Our most intelligent model to date" | 200K | $1.50 / MTok | $7.50 / MTok |
| Claude 3 Opus | "Powerful model for complex tasks" | 200K | $7.50 / MTok | $37.50 / MTok |
| Claude 3 Haiku | "Fastest, most cost-effective model" | 200K | $0.125 / MTok | $0.625 / MTok |

The context window did not separate the three models, since each was listed at 200K. Price did. Claude 3 Opus was the most expensive, at five times the batch rate of Claude 3.5 Sonnet for both input and output. Claude 3 Haiku was the cheapest, at one twelfth of the Claude 3.5 Sonnet rate. For every model, a million batch output tokens cost five times as much as a million batch input tokens.

These figures already reflect the batch discount, which Anthropic described as a way for developers to take advantage of infrastructure cost savings.